A status board at a solar installation company colors each plugin green or red by whether installers can get it. For the quote-builder plugin, the scan came back with an error and the developer does not know which color is honest.

In the Claude Enterprise Plugins API, with content scanning on, a version whose `content_scan` has `status` `errored` and `reason` `scan_unavailable` is a special case. The response does not show whether the scan withholds the plugin from members, so the board needs a third, undetermined state. Any other `errored` reason does withhold it.

Requests to serve this version behave differently too. `POST /v1/organizations/plugins/{plugin_id}` with `served_version_id` set to it checks the scan again, and the result determines the response. The API returns `503` if the result is still unavailable and `400 scan_failed` if the scan could not run.